# Interview guide: probing a candidate on self-hosted worker design

Use these prompts for engineers who will operate `self_hosted` environments in Claude Managed Agents (beta), where our own processes claim sessions from a work queue and run their tools.

**"Which helpers do the Python, TypeScript and Go SDKs offer?"** A strong answer names three. `EnvironmentWorker` covers polling, setup and tool runs, and suits most cases. `work.poller()` (TypeScript: `new WorkPoller()`; Go: `environments.NewWorkPoller()`) polls and hands over each claimed session, for example to launch a sandbox. `client.beta.sessions.events.tool_runner()` (TypeScript: `client.beta.sessions.events.toolRunner()`; Go: `client.Beta.Sessions.Events.NewToolRunner()`) takes a session ID and tool list and only runs tools for work already claimed.

**"When is `run()` the wrong method?"** `run()` (Go: `Run()`) continues indefinitely, taking sessions as they arrive. For a single item claimed by `ant beta:worker poll --on-work` or a custom poller, `handle_item()` (TypeScript: `handleItem()`; Go: `HandleItem()`) fits. It returns once the worker finishes with that session. Any omitted `work_id`, `session_id`, `environment_id` or `work_secret` comes from the matching `ANTHROPIC_*` variable.

**"Does memory sync every 15 seconds?"** Not on a clock. `memory_sync_interval` (TypeScript: `memorySyncIntervalMs`; Go: `MemorySyncInterval`) is the minimum gap between syncs of attached memory stores, 15 seconds by default. The worker checks it after each call to a tool running in the sandbox. `memory_sync_deletions` (TypeScript: `memorySyncDeletions`; Go: `MemorySyncDeletions`) controls whether local deletions reach the store.

**"How does a Python worker authenticate and react to signals?"** It reads `ANTHROPIC_ENVIRONMENT_KEY` and `ANTHROPIC_ENVIRONMENT_ID` through `os.environ`, then passes the key to `AsyncAnthropic(auth_token=environment_key)` and again as `environment_key=` on `EnvironmentWorker` from `anthropic.lib.environments`. It starts `worker.run()` with `asyncio.create_task`, binds `task.cancel` to `SIGINT` and `SIGTERM` through `loop.add_signal_handler`, and awaits under `contextlib.suppress(asyncio.CancelledError)`.